Claude Code's exit check for worktrees decides whether a worktree holds work worth keeping. A git worktree is a separate working directory with its own files and branch. When you exit an interactive session in a worktree that Claude created with git, Claude looks for three kinds of work: changed or untracked files, uncommitted work inside checked-out submodules, and new commits. Gitignored files such as `.env` are not counted as work, which means they can disappear at exit. Copy out anything you need before you leave the session.